The pre-built `pptx` Agent Skill, a folder of instructions, scripts, and resources that Anthropic maintains for PowerPoint files, is called from the Anthropic Python SDK as shown here with `claude-opus-5-6`. The `container` argument names the Skill at its `latest` version, and `tools` supplies the code execution tool, which Skills require.

```python
client = anthropic.Anthropic()

response = client.messages.create(
    model="claude-opus-5-6",
    max_tokens=4096,
    container={
        "skills": [{"type": "anthropic", "skill_id": "pptx", "version": "latest"}]
    },
    messages=[
        {"role": "user", "content": "Create a presentation about renewable energy"}
    ],
    tools=[{"type": "code_execution_20250825", "name": "code_execution"}],
)
```